Among the plugins in the Claude marketplace that are marked "Anthropic verified" is one made by system operator, which is the maker's name as the marketplace displays it. That plugin is Exporter.dev. Its page pairs the verification mark with a short description saying that users can search and read their Linear and Notion and see what changed, and it names system operator as the party that made it.